**How does Anthropic get the keys to verify JWTs from my identity provider? Do I have to upload them?**

Uploading is only one of three options. When you register a federation issuer in the Claude API with `POST /v1/organizations/federation_issuers`, the `jwks` field controls how the issuer's signing keys are obtained for signature verification. Its `type` selects the shape:

- `discovery` resolves keys through OIDC discovery.
- `explicit_url` fetches keys from a fixed JWKS URL.
- `inline` uses a static key set that you provide.

Leave `jwks` out and the issuer defaults to OIDC discovery, which you can also request explicitly:

```json
"jwks": { "type": "discovery" }
```

With `discovery` and no `discovery_base`, the issuer URL must be publicly reachable over HTTPS.